On the first of the month Owen, a contracts manager, opens his laptop mid-morning expecting fresh variance tables in each firm's subfolder. He had closed the lid the night before, and his review was set for 8am.

His monthly outside counsel review runs as a Claude scheduled task, which executes his `/counsel-spend-review` skill and writes results to a folder on his own computer. To use a local folder during a scheduled task, Claude needs the computer to be on and awake, with the Claude desktop app open, so that it can access the folder. For next month, Owen leaves the machine running and awake with the desktop app open ahead of the scheduled time.